Every morning at nine, staff at Kenji's company flood an internal assistant with questions. The assistant runs on the TypeScript Agent SDK in a persistent container, and Kenji has been sending throwaway prompts a few minutes early so that something is already running when people arrive.

The TypeScript version of the Claude Agent SDK has calls for this. Each session runs on a `claude` CLI subprocess, and `startup()` pre-warms those subprocesses ahead of incoming traffic for long-running sessions. Kenji can call `startup()` before the rush and drop his dummy prompts.

One condition changes the choice. If a session's working directory isn't known until its first request arrives, pre-warm with `prewarm()` instead of `startup()`. Should Kenji's assistant pick a folder based on which department sends the first message, `prewarm()` is the call to use.